A vineyard foreman approves an irrigation change on his tablet, the app crashes, and on relaunch the same approval dialog appears. The developer's code shows the dialog for any pending request marked as needing approval.

The app runs on Claude Managed Agents, where the irrigation function is a custom tool that the app executes. The mark is `evaluated_permission` on the `agent.custom_tool_use` event. After a reconnect to a paused session, a call that was already approved still shows `ask`, so that value alone can't tell the app whether the foreman answered.

The app should look through the session's events for its own `user.tool_confirmation`. In `events.list()`, a confirmation counts only if it has a `processed_at`. When one is there, the app skips the dialog and sends only the `user.custom_tool_result`. It drops the call if the thread has terminated or if a result it didn't send already appears.